**Capture point: how close to the wire**

The capture point is the place in a request's path where bodies get recorded for a preserved-thinking diagnosis, the search for edits that invalidate earlier `thinking` blocks on models such as Claude Mythos 5.2. Where possible it sits at the HTTP layer, implemented as an SDK hook, a logging transport or a proxy. A deployment with a gateway, proxy or model router in front of the Claude API records requests as they leave that component, because a router can rewrite the system prompt, tools or history once application code has built the request.